**Q: Am I right that Order by Cash App covers checkout too, and isn't only for browsing restaurants? I'd like to finish the whole order while chatting with Claude.**

Yes, checkout is included. According to its listing in the Claude marketplace, the Order by Cash App plugin supports four steps, all within the Claude conversation. A user can discover nearby restaurants, compare menus, customize the order and then check out. Browsing is therefore only the first part of what the plugin offers. The listing's own wording is: "Discover nearby restaurants, compare menus, customize your order, and check out, all in the conversation."